To pass an install-time setting into a bundled MCP server, the manifest maps it to an environment variable, as in `"ROOT_DIR": "${user_config.rootDir}"`. The code then reads that same name, unchanged, because there is no auto-prefix:

```typescript
const ROOT = (process.env.ROOT_DIR ?? join(homedir(), "Documents"));
```

Bundle-relative paths use `${__dirname}`, for example `"${__dirname}/server/index.js"`. Both substitutions belong in `server.mcp_config`, the MCPB manifest block giving the literal `command`, `args` and `env` to spawn, as Anthropic's build-mcpb skill in the mcp-server-dev plugin explains.